The first `mcpServers` entry under `networkPolicy.egress` in the Claude Enterprise MCP tunnel Helm chart ends the default rule that allows pods in the release's namespace. List all of your MCP servers, including the ones in that namespace. An entry has `labels`, `namespace` and `port`, or it has `cidr` and `port`:

```yaml
networkPolicy:
  egress:
    enabled: true
    mcpServers:
      - {labels: {app: docs-mcp}, namespace: docs, port: 8080}
      - {cidr: 10.0.12.7/32, port: 9000}
```

Leave `networkPolicy` out if you don't use the chart's egress policy.